Application code can hook into Zoom Meeting SDK caption events on Windows by passing up to two functions, each taking a `const std::wstring&` and an `unsigned int` and returning nothing. Either may be left out, since the constructor parameters `onTranscription` and `onCaption` default to `nullptr`. For turning wide strings into `std::string`, a private `wstringToUtf8` helper is declared alongside the stored callbacks. This design belongs to `ClosedCaptionControllerEventListener`, the example class in the Zoom plugin's Windows captions guide.

```cpp
private:
    TranscriptionCallback m_onTranscription;
    CaptionCallback m_onCaption;
    std::string wstringToUtf8(const std::wstring& wstr);
```